A slide for leadership is nearly done: the survey-analysis team's cheaper Claude configuration "matches quality on the test split." Someone asks which data decided the winner of each tuning round. The answer is that same split.

In a Claude cost-reduction search, any split whose score picks each round's winner is a selection set, whatever it is called. A holdout is data that played no part in those choices, and the label "test" does not create one. Selections scored on the data that chose them overstate the win.

The headline number should come from confirm runs that were pre-registered, meaning planned and written down in advance. The team should also expect train-to-holdout shrinkage: the gain measured on held-out data is likely to be smaller than what the selection rounds showed. The slide carries the confirm's number.